**Q: I've got an agent running happily in a cloud environment on Claude Managed Agents, but now its tools need to run on our machines. Do I have to rebuild the agent from scratch?**

No rebuild is needed. In Claude Managed Agents (beta), the model, prompt, and tools are set on the agent rather than on the environment, so one agent definition works with either option. The switch looks like this:

1. Keep the agent you have.
2. Create a `self_hosted` environment.
3. Reference that environment's ID in new sessions and deployments.

A self-hosted sandbox also needs a worker, the program you run to execute the agent's bash and file tool calls. Check first whether you depend on cloud-only features, such as the `file` and `github_repository` session resources, because those stop working.